Anthropic's advance expiration email goes to the person who created a Claude Developer API key, and it is sent before the key expires if the key lasts at least 3 days. Two other places show the date so that you can rotate in time. The API keys table in the Claude Console lists each key's expiration. The Admin API, which manages an organization, reports each key's `expires_at` on both List API Keys and Retrieve API Key.